A theater-company rehearsal planner gets a `500` while renewing a troupe's Claude credentials, resends at once, and this time receives a `429`. Its code follows the usual path for rate limits and queues a third attempt.

The third attempt has to be cancelled. Under Linked billing (Claude Platform OAuth, in beta), the immediate second send of a refresh token to `auth.claude.com`, made because the first might have worked, counts only if it returns new tokens. The app then stores those tokens and uses only them. Any other result, including this `429`, no answer at all, or a second request that can't go out in time, means the refresh token isn't sent again. The first request might have replaced it, and a replaced token arriving after 30 seconds ends the connection. The planner stops refreshing that troupe and links it again.